**Q: My simulator pane says "Claude's iOS Simulator tools are turned off by your organization." What causes that, and who can fix it?**

In Claude Code Desktop on macOS (the iOS Simulator pane is in public beta), that message means your organization set one of these:

* A required sandbox in managed settings, which can turn the tools off on Claude Desktop v5.1231.0 or later
* Claude Desktop's `allowedWorkspaceFolders` policy on the Mac, which turns them off on v5.1231.0 or later
* The `disableMobileSimulatorTools` managed setting

Ask your administrator to remove each of these that is set. An administrator who requires the sandbox has another option for that one: set `allowMobileSimulatorToolsOutsideSandbox` to `true` and keep the sandbox. Build scripts and apps that Claude runs with the tools then run on the Mac outside the sandbox.